`.expiresInSeconds(86400L)` on the `FileUploadParams` builder makes an upload to the Claude Files API expire 86,400 seconds, or one day, after it is uploaded. The Anthropic Java SDK takes the value as a long, hence the `L` suffix. Use it with `client.files()` and no beta header, on SDK 2.56.0 or later.

```java
FileMetadata temporary = client.files().upload(
    FileUploadParams.builder()
        .file(Paths.get("/path/to/doc.pdf"))
        .expiresInSeconds(86400L)
        .build());
```